Daily use of Claude by about 90% of roughly 900 tech and product staff is the adoption level that Anthropic's case study recorded at the healthcare company Doctolib when it was written. Among the AI tools used by Doctolib's engineering organization at that time, the one used most was Claude Code.